# Troubleshooting: a managed local MCP server is missing in Claude Desktop on 3P

**Symptom.** An administrator added an entry with `transport` set to `stdio` (a server run as a local command) to `managedMcpServers`, and some or all users do not get it.

**Missing on every operating system.** Inspect `platformOverrides`, the object whose `win32`, `darwin` and `linux` blocks replace the entry's own settings per operating system. An error in any one block removes the server everywhere, so a typo under `linux` also takes it away from Mac and Windows users.

**Running with the wrong arguments or variables.** Overrides replace lists and maps whole; nothing is merged. An `env` under `darwin` must repeat every variable that Mac users need. Settings omitted from a block keep the entry's value. Check `envHelper` as well: this script prints variables as a JSON object at server start, its result is cached for `envHelperTtlSec`, and what it prints outranks `env`.

**Missing only on some devices.** Older versions disregard `platformOverrides` and use the entry's values. Those versions, and some later ones, discard a local entry that has no `command` of its own. While devices are still being updated, place the Windows values directly in the entry.

**The helper has not taken effect.** When a bootstrap server delivers `envHelper`, it waits for user approval, except where machine-scoped device management set the bootstrap server's address. The `trustBootstrapDelivery` key overrides that default. An MDM profile, the local configuration file and the Enterprise Admin Console apply the value without approval.

**The server is slow to come up.** `startupTimeoutSec` is the longest wait, in seconds, for the server to start and list its tools. Its default is 120, so a server that needs longer needs a higher value.